Two Claude key types can be ruled out when choosing a credential for the Compliance API, since neither works with it. One serves the Claude Enterprise Analytics API and is made on the claude.ai API settings page: the Analytics API key. The other calls Claude models and is made on the Claude Console's API keys page: the Claude API key, which begins with `sk-ant-api03-...`.